The admin screen for a public library's e-book cataloguing agent has two buttons beside each container setup, "Remove" and "Freeze", and the developer planned to wire both to one call. Claude Managed Agents needs two. A setup of this kind is an environment, a reusable configuration template for the containers that sessions run in, and deleting one is a different operation from archiving it.

```
DELETE /v1/environments/{id}
POST /v1/environments/{id}/archive
```

"Remove" maps to the `DELETE` request, which returns 204. "Freeze" maps to the archive request, which leaves the environment in place but makes it read-only: existing sessions continue, and new sessions cannot reference it. The label "Freeze" suggests a later thaw, so it should be changed. Archiving is permanent, because the API has no unarchive operation.